The private marketplace, an admin-managed catalog of company-approved Claude Cowork plugins, is not in the same state at every company. Some organizations have one running, with a clear owner to hand plugins to. Others have not set one up yet. Your path for distributing a plugin therefore depends on what your admin has configured. If you don't know who could get a plugin onto the marketplace, finding that person is your next step.